`IZoomVideoSDK` is the main singleton object of the Zoom Video SDK for Linux, meaning the one shared instance of its class, and it covers session creation, callbacks and features. The Linux API reference in the partner-built Zoom plugin for Claude places it first among five Core SDK classes. The other four are `IZoomVideoSDKSession`, the session information interface; `IZoomVideoSDKDelegate`, which holds the event callbacks for session events; `IZoomVideoSDKUser`, the user object interface; and `IZoomVideoSDKUserHelper`, the helper for user management.